Get Skill Usage is a beta Claude API endpoint, called as `GET /v1/organizations/analytics/skills`, that returns usage metrics for each skill in an organization. Rows come back sorted by skill name, and the response is paginated with a cursor. The endpoint is available to organizations on a Claude Enterprise plan, and the API key that makes the call must carry the `read:analytics` scope.

```http
GET /v1/organizations/analytics/skills?date=2026-03-02
```